Every author of a Model Context Protocol (MCP) proposal (SEP) chosen for discussion gets an invitation to the Core Maintainer meeting from the release manager, and so does the applicable Working Group lead or designated Core Maintainer. Whether a Working Group or the Core Maintainer group sponsored the SEP makes no difference to its queue, its review schedule or what acceptance requires. Both rules are part of SEP-3398 (Release Cycle Updates), accepted 2026-10-14.